A data analyst asked for more room to spend on Claude during a busy reporting week, and the request went through without anyone reviewing it. Her manager wonders whether the higher cap is now permanent.

It is not. In the Claude API's beta Spend Limits API, this situation is described by the object `BetaSpendLimitAutoRaise`: an automatic raise on a per-user limit, set when a member's spend-limit increase request was approved automatically. Anthropic reverts the limit some time after `expires_at`, unless the limit is set to a different amount first.

Two conditions matter to the manager. The revert happens "some time after" `expires_at`, so that value is not the exact moment of the change. And if the analyst's limit is set to a different amount before the revert occurs, Anthropic does not revert it. Left untouched, the raise is undone.